A freelance data analyst chats with Claude every day under a paid subscription and now wants to try calling Claude from a script that summarizes survey answers. She would like to know whether her subscription gives her anything toward that kind of programmatic use.

The answer depends on her plan. Claude Max, Ultra, and Team plans include monthly credits for the Claude API, the interface through which code calls Claude. If she subscribes to Max or Ultra, her plan includes these monthly credits, and they fit her script experiment. If she later joins a consultancy that has a Team plan, the arrangement has a shared form: credits for all seats are pooled into one monthly balance, capped at $500, and the usage is never charged to the Claude plan.